**Q: I'm going abroad for two weeks. I assume my scheduled tasks in Claude will stop signing in to websites until I'm home?**

They won't stop. Saved logins, the beta feature rolling out gradually on Pro, Max, and Ultra plans that lets Claude sign in to sites for you, are available only while you're in the US. During your trip, you can't see or manage them until you're back. Scheduled tasks that you already approved to use a login keep signing in while you're away, and Claude can act as you on those sites. To stop one, delete the task or log out of all devices. The "Log out of all devices" option is in Settings > Account.